Optional fields make up most of the hillclimb v2 `state.json`, the file that Claude Platform's eval report renderer turns into `report.html`. A field is optional unless the schema marks it required. The renderer displays whatever it finds and hides whatever is missing. With only `metrics`, `variants` and `examples` filled in, the state renders fine. A maximal state that adds reps, splits, judge explanations, attachments and confidence intervals (CIs) gets all of those rendered as well.